**Decision guide: does a task fall within the Zoom Plugin's stated scope?**

A developer browsing the Claude plugin marketplace can check a task against the Zoom Plugin's listing by asking three questions. The listing is found at claude.com/marketplace/plugins/zoom-plugin.

**1. Is the task about a Zoom integration?** An integration is code that links Zoom to other software. Zoom integrations are what this Claude plugin is described as being for, so a yes here is the starting condition.

**2. Which stage is the work in?** The listing names three stages. A developer who is still working out a design is planning, one who is writing the code is building, and one who is tracking down a fault is debugging. Each of the three appears in the plugin's description.

**3. Which technology does the work touch?** Five areas are named: REST APIs (interfaces called over HTTP), SDKs (software development kits), webhooks (event notifications sent from one system to another), bots (automated programs), and MCP workflows (those built on the Model Context Protocol, which connects AI models to tools and data).

Some sample tasks show how the answers combine:

| Task | Stage | Area |
|---|---|---|
| Sketching the design of a Zoom bot | Planning | Bots |
| Writing code that calls a Zoom REST API | Building | REST APIs |
| Finding why a Zoom webhook handler fails | Debugging | Webhooks |

Every row pairs one of the listed activities with one of the listed areas, so each task matches what the marketplace listing says the Zoom Plugin is for.